**Q: There's a `caller` field on browser tool use blocks in the Claude API beta. I figure it identifies the end user who sent the request, and that it's always present. Right?**

Neither part is right. In the beta Messages reference, `caller` has the type `BetaToolUseCaller`, and it tells you which party invoked the tool call. The two possibilities are the model directly, or a server tool acting on the model's behalf. The field is also optional, so code that handles browser tool use blocks should allow for its absence. It appears on blocks such as `BetaBrowserHoverToolUseBlock` and `BetaBrowserKeyToolUseBlock`, alongside `type`, `id`, `input`, `name` and `toolset_name`.